A controller at a job shop hesitates before telling an assistant what the plant pays per labor hour, because she doesn't know where the number will end up. When the `onboarding` skill of the Claude for Manufacturing plugin asks for the labor and burden rates, Claude explains the handling in the question itself. It says the values will be saved in the plant profile so that quotes and the morning report can use them without asking again. It warns that anyone at the plant who can see the plugin's memory can read that profile, and states that the numbers never go on a customer quote. It also offers an alternative: if she would rather keep the rates out of the profile entirely, her IT team can set them as environment variables instead.